Ravi runs a cluster for a logistics company and wants a single Claude Code slash command that accepts an app, a target environment and a version, and checks the cluster first.

The plugin-dev plugin's frontmatter reference has a "Complex Command" example for deployment that uses all common fields:

```markdown
---
description: Deploy application to environment
argument-hint: [app-name] [environment] [version]
allowed-tools: Bash(kubectl:*), Bash(helm:*), Read
model: sonnet
---

Deploy $1 to $2 environment using version $3

Pre-deployment checks:
- Verify $2 configuration
- Check cluster status: !`kubectl cluster-info`
- Validate version $3 exists

Proceed with deployment following deployment runbook.
```

`argument-hint` documents the three expected arguments, and the body refers to them in the same order as `$1`, `$2` and `$3`. `allowed-tools` filters Bash to `kubectl` and `helm` commands and adds `Read`. `model: sonnet` specifies which Claude model executes the command. The cluster status check is inline bash execution, written !`kubectl cluster-info`.